**What does `review_expiry_days` control?**

*Spotted `review_expiry_days` in the Terraform setup file for our Enterprise Frontier Safeguards bucket. What is it, and is there a CloudFormation equivalent?*

It sets how long Safety Cases, Safety Notices and your response files are kept in the Amazon S3 Case bucket for Enterprise Frontier Safeguards (beta on Claude Platform). The default is 2,555 days. To keep those files longer, set `review_expiry_days` in Terraform, or `ReviewExpiryDays` in CloudFormation, when you deploy the setup file.

The number has a second effect. After one of these files expires, or is replaced or deleted, it stays as a noncurrent version for up to that number of days. Transcripts follow their own schedule and expire after up to 30 days.